A project that needs Claude to work on webpages and also on a desktop can stay within one language, as long as that language is Python or TypeScript. Anthropic's SDK for each of the two includes a class for either kind of work: the browser toolset class for the web and the computer toolset class for the desktop. Keep in mind when planning that the two classes are in beta.